`compaction.summary_triggers` is the setting to fill in when self-hosted Claude Managed Agents is upgraded from 0.17.0 or earlier and a model gateway, proxy, or inference provider refuses compaction requests. List each model ID under it, with a token count equal to 60% of that model's context window. If the list is missing in such a setup, long sessions fail.